**Largest and smallest Zoom Phone API tags**

The tag index in the Zoom plugin's inventory of the Zoom Phone API counts the operations in each tag, meaning each named group of endpoints. Outbound Calling is the largest with 24 operations. Users follows with 18, Call Queues and Common Areas have 17 each, Shared Line Group has 16, Call Logs 15, Auto Receptionists 13 and Sites 12. At the other end, Shared Line Appearance and SMS Consent contain only 1 operation each.